# Review of a proposed folder list for Claude Desktop SSH remote sessions

An administrator proposed these `allowedWorkspaceFolders` entries for Linux hosts, where Claude Code runs during SSH remote sessions. Claude Desktop won't start a session in a directory outside every entry, so the list needs the folders that users work in.

| Path | `mode` |
| - | - |
| `/home` | not set |
| `~` | `ro` |
| `%PROJECTS%` | not set |
| `/srv/alice` (link to Alice's home) | not set |
| `~/keys` (link to `~/.ssh`) | not set |
| `/data/specs` | `ro` |
| `/data/specs/drafts` | writable |

**`/home`: remove.** It contains the SSH user's home, whose SSH keys and shell startup files Claude could then read.

**`~`: remove.** On the host it means the SSH user's home, and `ro` doesn't stop Claude from changing those files. Sessions don't enforce `mode` on an entry that is or contains `~/.claude`, so narrower folders are needed. Windows hosts don't enforce `mode` either.

**`%PROJECTS%`: replace.** The host ignores `%VAR%` entries.

**`/srv/alice`: remove.** For a link to a home, or to a folder containing one, list neither link nor target. Use working folders such as `~/projects`, written from `~` instead of from the link.

**`~/keys`: remove.** The same holds for a link to a hidden folder in a home, or to a folder inside one. Users should work in a listed folder that is neither hidden nor their home.

**`/data/specs/drafts`: move.** Where the read-only rules apply (Claude Desktop 2.31226.0 or later), Claude's file tools refuse to create or change files under `/data/specs`, even in bypass permissions mode. They treat a writable entry nested in a read-only one as read-only too.